"When is my next meeting with the product team?" is the kind of question Claude can answer from your own schedule, and you can keep going in that conversation by asking who is attending, when the event starts, how long it runs, or what related meetings and patterns exist. Claude also takes requests that change the schedule, such as booking a 30-minute budget review for Friday at 2 PM. Both kinds of request rely on having the Google Calendar connector turned on in the conversation.